**Could code in the cloud environment get around our connector rules?**

*"I've administered Team for a while. With unified Claude running things in a VM, where are connector policies enforced, and can Claude push files into our connected apps?"*

Connector policies, Blocked and Always ask, are set in Organization settings > Connectors. In the unified Claude experience, Anthropic enforces them outside the cloud environment, on every connector call.

File movement has its own pair of beta settings in the same place. **File uploads to connectors** controls whether Claude can send files to connected apps, and **File downloads from connectors** controls whether it can save files from them. Both are off by default, so neither transfer happens until the matching setting is turned on.